A public library's acquisitions assistant shows librarians a status line. The developer expected it to read "finished" the moment a turn halted, but it lags and sometimes asks for input.

On Claude Managed Agents (beta), a session with async tools runs tool calls in scripts that can outlast a stop. If no message comes, the thread goes idle once each script has ended or needs an answer. An error that comes as the thread starts to run again is the exception.

The idle event's reason should drive the status line:

| Situation | Reason |
| --- | --- |
| A call waits on you | `requires_action` |
| No script is open | The stop's own, such as `budget_reached` or `retries_exhausted` |

A refusal needs extra care: with no script open, its idle event can have `end_turn`, which looks like an ordinary finish.